A project named **Northwind (1)**, or a second copy of a session, can show up in Claude Desktop on third-party (3P) after the same folder is imported twice. Projects may come in again with a number appended, and any session modified since the first import is brought over as a separate one. From version 3.1623.0, sessions marked as already imported are skipped, whereas earlier versions recopy all of them. This is how step 2, **Claude & Code**, of the **Import from Claude** wizard treats a repeated folder.